**Q: A colleague mentioned that Claude Code can send "hints" to a router. What are those, and do they have bits of the conversation in them?**

They're called gateway hint headers, and they require Claude Code v2.1.273 or later. Each one is a per-request fact that an LLM gateway or router can use to schedule, cache, or attribute the request. Examples include `x-claude-code-request-class`, which says what kind of request it is, and `x-claude-code-compaction`, which marks a conversation-summarizing request. The headers exclude prompt text and file contents, and every value is printable ASCII. With a custom base URL they are off by default; set `CLAUDE_CODE_GATEWAY_HINT_HEADERS=1` to receive them.